# The Benevity Connector in Claude: An Overview

Benevity maintains a database of verified nonprofit organizations. The Benevity connector links Claude to that database, so a person chatting with Claude on a paid plan can discover charitable organizations and research them in the conversation. The integration is built on Claude's ability to use remote connectors.

## How organizations are found

Claude can query the database along three lines:

- **Cause**: the issue an organization works on, such as ocean conservation or STEM education.
- **Location**: the place the person cares about, such as a city or a region.
- **Keyword**: a term to search for, which covers both local organizations and international ones.

The scope of the data is global. Benevity's records cover nonprofits worldwide, which means someone looking into a neighborhood charity and someone looking into an organization on another continent are using the same connector and the same database.

## What a result contains

For an organization it finds, the connector supplies a detailed profile. That profile includes the organization's mission statement, descriptions of its programs, and its geographic focus, meaning the areas where its work is concentrated. Direct links to the organizations' own websites come with the results, so a reader can move from the profile in Claude to the nonprofit's site.

## Review questions

1. Which three search dimensions does the Benevity connector offer? *Cause, location, and keyword.*
2. Which Claude capability does the integration depend on? *The ability to use remote connectors.*
3. Is the database limited to one country? *No, it includes nonprofit organizations worldwide.*